Onboarding notes for a health plan's analytics team fall to Mei, its technical writer. She has already documented how to add the Claude for Healthcare plugin from Anthropic's anthropics/healthcare repository:

```bash
/plugin marketplace add anthropics/healthcare
/plugin install healthcare@healthcare
```

Now she asks whether a future self-hosted server from the same repository would be added with a similar install line.

It would not. Packages in the repository's top-level `servers/` directory, which is reserved for customer-hosted MCP (Model Context Protocol) server source, are npm or PyPI artifacts, not installable plugins. They are run via `npx` or `uvx`, and a plugin references them by `command` in its `.mcp.json`. So Mei's notes should keep the two apart: `healthcare` is the plugin to install, while a `servers/` package is something a plugin refers to. The directory's README also says nothing is there yet.